Thirty days after a Claude for Government user last signed in on a given computer, a new sign-in request can appear even though neither the idle timeout nor the maximum session length has ended the session. The count runs from the most recent sign-in to the application on that computer, and the application that makes this request is Claude Desktop.